**Same Claude request body, no `thinking` key, different behavior per model. What's the rule?** *We route Messages API traffic across several models.*

Each model has its own default for a request that leaves out the `thinking` field.

- **Thinking stays off:** Claude Opus 4.8, Opus 4.7, Opus 4.6, Sonnet 4.6, Opus 4.5, and Haiku 4.5.
- **Adaptive thinking runs:** Claude Fable 5.2, Mythos 5.2, Opus 5.6, Sonnet 5.6, Opus 5.5, Sonnet 5.5, Haiku 5.5, Fable 5.1, Mythos 5.1, Fable 5, Mythos 5, Mythos Preview, Opus 5, and Sonnet 5.

Adaptive thinking means that Claude determines whether to think and how much. A router that moves one unchanged request from Claude Opus 4.8 to Claude Opus 5 therefore moves it from no thinking to adaptive thinking.